**Q: I strip the quote marks off `ant` output with `tr -d '"'` before reusing an ID. Feels hacky. Is there something built in?**

Yes, the `-r` flag, long form `--raw-output`. When the transformed result is a string, Anthropic's `ant` CLI prints it without quotes, following jq semantics. Pair it with `--transform`, which takes a GJSON path, to get a scalar that the shell can use as is.

This creates an agent in Managed Agents (beta), saves its ID and then reuses it:

```sh
AGENT_ID=$(ant beta:agents create --name "My Agent" --model '{id: claude-sonnet-5-6}' \
  --transform id -r)
ant beta:agents retrieve --agent-id "$AGENT_ID"
```

Here `--transform id` picks the `id` field from the response, and `-r` leaves off the surrounding quotes, so the `tr` step can go.